**`downloads.claude.ai` (Claude Code installer host)**

`downloads.claude.ai` is the host from which the Claude Code installer downloads. A header-only request to its `latest` release URL shows whether your machine can reach it. On macOS and Linux, run:

```bash
curl -sI https://downloads.claude.ai/claude-code-releases/latest
```

Windows PowerShell needs the executable's full name:

```powershell
curl.exe -sI https://downloads.claude.ai/claude-code-releases/latest
```

The `.exe` suffix matters because PowerShell aliases plain `curl` to `Invoke-WebRequest`, and that cmdlet rejects the `-sI` flags.